Three geographic settings describe a Claude API Workspace. The region where workspace data is stored is `"us"`, can't be changed once the Workspace exists, and appears as `workspace_geo`. The inference geo applied to requests that omit the parameter, either `"global"` or `"us"`, is `default_inference_geo`. The permitted inference geos, given as an array of `"global"` and/or `"us"` or as `"unrestricted"` for all geos, are in `allowed_inference_geos`. Together they make up the `data_residency` object of the `BetaWorkspace` returned by the beta Create Workspace endpoint.

```json
{
  "allowed_inference_geos": ["us"],
  "default_inference_geo": "us",
  "workspace_geo": "us"
}
```